Thirteen models can run the pipeline behind a Claude Managed Agents dream, the research preview job on the Claude API that curates an agent's memory store. The Opus options are `claude-opus-5-6`, `claude-opus-5-5`, `claude-opus-5`, `claude-opus-4-8` and `claude-opus-4-7`. Sonnet is covered by `claude-sonnet-5-6`, `claude-sonnet-5-5`, `claude-sonnet-5` and `claude-sonnet-4-6`. Fable contributes `claude-fable-5-2`, `claude-fable-5-1` and `claude-fable-5`, and the single Haiku entry is `claude-haiku-5-5`. The chosen ID is passed as `model` at dream creation.